Noor develops an internal assistant for a logistics company, and one of her tools returns the name of another tool. She has been writing that name into a sentence of result text, but she would prefer a structured way to point at a tool by name.

The Claude Messages API defines a tool reference block that can be included in `tool_result` content. It has `type: "tool_reference"`, a `tool_name`, and optional `cache_control`. The `tool_name` must be 1 to 256 characters and match `^[a-zA-Z0-9_-]{1,256}$`, so only letters, digits, underscores and hyphens are allowed.

```json
{
  "type": "tool_result",
  "tool_use_id": "call_3",
  "content": [{"type": "tool_reference", "tool_name": "track_shipment"}]
}
```

Because the block sits inside the `content` array, Noor uses the array form of `tool_result` content. A name such as `track shipment`, with a space, would not match the pattern.